Starting a blank file for Slack login storage, the developer of a climbing gym's route-update agent wants the import block right before writing any logic. The code will use Claude Managed Agents vaults, which hold MCP server credentials, through the beta API of the Anthropic Java SDK.

The vault's own params class, `VaultCreateParams`, is in `com.anthropic.models.beta.vaults`. One level deeper, `com.anthropic.models.beta.vaults.credentials` contains the credential params and the `BetaManagedAgentsMcpOAuth*` classes. The `expiresAt` timestamp uses the JDK's `java.time.OffsetDateTime`.

```java
import com.anthropic.models.beta.vaults.VaultCreateParams;
import com.anthropic.models.beta.vaults.credentials.BetaManagedAgentsMcpOAuthCreateParams;
import com.anthropic.models.beta.vaults.credentials.BetaManagedAgentsMcpOAuthRefreshParams;
import com.anthropic.models.beta.vaults.credentials.BetaManagedAgentsMcpOAuthRefreshUpdateParams;
import com.anthropic.models.beta.vaults.credentials.BetaManagedAgentsMcpOAuthUpdateParams;
import com.anthropic.models.beta.vaults.credentials.CredentialCreateParams;
import com.anthropic.models.beta.vaults.credentials.CredentialUpdateParams;
import java.time.OffsetDateTime;
```

These lines cover creating a vault, adding an OAuth credential and rotating it. If the vault also gets metadata, the file needs `com.anthropic.core.JsonValue` to wrap the values.